**Troubleshooting Claude Tenant Restrictions: 403 and 400 errors**

With Tenant Restrictions (for Enterprise plans and Console organizations), a network proxy injects the `anthropic-allowed-org-ids` header to name the Claude organizations allowed on a corporate network. The status code of a failed request tells you where to look.

**Symptom: 403, "Access restricted by network policy. Contact IT Administrator."**

```json
{
  "type": "error",
  "error": {
    "type": "permission_error",
    "message": "Access restricted by network policy. Contact IT Administrator.",
    "error_code": "tenant_restriction_violation"
  }
}
```

The user's organization is not on the allowlist. Check which organization the user is signed in to, and compare its UUID with the list that the proxy sends.

**Symptom: 400, "Multiple anthropic-allowed-org-ids headers"**

One header name showed up more than once on a single request. Change the proxy so that it overwrites each header instead of appending a second copy.

**Symptom: 400, "Malformed anthropic-allowed-org-ids headers"**

This message has three possible causes. Long allowlists can be split over several header lines, with `;n=K` on the base header declaring how many lines there are. The error appears when that `;n=K` value is invalid, when a declared continuation slot is missing or an extra one is present, or when the allowlist holds more than 500 UUIDs in total.

For a split allowlist, confirm that the proxy sends every slot it declares: `;n=3` means three headers must be on the request. Also confirm that the proxy overwrites these headers on every request rather than adding them only when they are absent.